**Keeping `Prompt is too long` from appearing**

With default settings, Claude Code normally avoids overflowing the model's context window, so `Prompt is too long` does not usually appear. When it does, check whether you switched off the feature responsible, either through `/config` or by setting `DISABLE_AUTO_COMPACT`. You can re-enable it, or you can take over the job by running `/compact`, which summarizes earlier turns, while the window still has room. The feature that handles this without your involvement is auto-compact, and it is enabled unless something turns it off.